Every week, the status of each open known issue in a knowledge base should be updated. Before any new article is published, a peer should review it, and an SME (subject matter expert) should also look at it if the content is technical. Both tasks are part of a schedule meant to counter the way knowledge bases decay when left unmaintained. The schedule is laid out in `/kb-article`, a skill in the customer-support plugin that Anthropic keeps in its knowledge-work-plugins repository.